A high school teacher trying Agent Battle sees her bot find a few diamonds, clear them out, and then keep tunneling along the same passage with nothing to show for it. She asks what it should do once a find runs dry.

The answer in the `mining` skill of Agent Battle, Anthropic's Claude Managed Agents workshop demo in anthropics/cwc-workshops, is to relocate. After exhausting a vein, the agent calls `go_near` with a position at least 30 blocks away horizontally, keeping the same y, and only then searches again. The skill gives its reason: diamond veins do not cluster, so digging the same corridor repeatedly wastes turns. In practice the agent changes x or z by 30 or more blocks and leaves its depth unchanged before starting the next search.